Short-lived files suit the owner of a birdwatching Q&A app, so he plans to have review paperwork in his Claude storage bucket vanish after a week. In the Terraform setup for Enterprise Frontier Safeguards (EFS), that means lowering `review_expiry_days`, which carries risks. A review file, meaning any object whose name starts with `review-`, expires even if its review is unfinished. He should ask Anthropic for the time to respond to a case and set the variable at least 8 days longer. A new number also applies to what is already in the S3 bucket, so lowering it can expire older files and remove earlier versions.

Expiry isn't instant removal. An expired, replaced or deleted review file stays as a noncurrent version for the same number of days again, at most 3 for a summary. Removing a file at once takes deleting all its versions.